While researching why a Model Context Protocol (MCP) design turned out the way it did, a graduate student named Anil learns that the group behind it has been closed down. He is concerned about what became of its written material, and he is unsure whether to post his question in the group's old chat channel.

Retirement has the same two effects for MCP working groups and MCP interest groups. The retired group's documentation is archived, and its channels are marked inactive. Anil should therefore look for the group's documentation as archived material. The inactive marking on the channel tells him the group no longer operates there, so he takes his question to a current group instead. How the group came to be retired makes no difference, because both effects apply in every case.